Two accuracy figures, 99.9% and 99%, appear in the Claude customer case study on L'Oréal for the company's conversational analytics applications. The summary states 99.9%, while the outcome section states 99%. Each is compared with the same baseline of 90%, which L'Oréal reached with previous GenAI approaches before its Claude-based system. According to the case study, the gain was building employees' trust and confidence in adopting the new capabilities at scale.